`traces.max_content_bytes` is a Number on `anthropic_beta_telemetry_destination`, the OpenTelemetry destination resource of the Anthropic Terraform provider. It is the most bytes of content that one exported span can contain, from 1 up to the API's maximum. `null` sets no bound, so only the API's maximum applies, and on create leaving it out is the same as `null`. The error for a value above the maximum states the maximum.

```terraform
traces = { max_content_bytes = null }
```